Two hours, written as 7200 seconds, is the lifetime given to a fresh Zoom Meeting SDK JWT in the Zoom plugin's Node.js example from Anthropic's knowledge-work-plugins repository. Both `exp` and `tokenExp` add that amount to the current time, `iat` records the present Unix time in seconds, and `appKey` carries the SDK key.

```javascript
const jwt = require('jsonwebtoken');
const token = jwt.sign(
  { 
    appKey: 'YOUR_SDK_KEY',
    iat: Math.floor(Date.now() / 1000),
    exp: Math.floor(Date.now() / 1000) + 7200,  // 2 hours
    tokenExp: Math.floor(Date.now() / 1000) + 7200
  },
  'YOUR_SDK_SECRET'
);
```

The SDK secret is the second argument, and the signing is done by `jwt.sign()` from the `jsonwebtoken` package.